The per-message effort list for Claude Platform on AWS names Claude Fable 5.2, Claude Fable 5.1, Claude Opus 5.6, Claude Opus 5.5, Claude Opus 5, Claude Sonnet 5.6, Claude Sonnet 5.5 and Claude Haiku 5.5. Those eight models can take a `system` message that changes the effort level for later turns, as a Messages API beta. Compared with the Claude API's ten models, the list lacks only Claude Mythos 5.2 and Claude Mythos 5.1.